Marisol, development director at a youth music charity, is meeting a couple who have made the organization's largest gifts. All she has on hand is a staff deck of attendance tables, and she doubts that rows of figures will hold their attention.

For major donors, visualizations built with Claude should emphasize impact narratives and return on investment, since those are what this audience seeks. An impact narrative is the story of what the program changed, and return on investment relates results to the money put in.

Marisol uploads her program spreadsheet as a CSV file and tells Claude that the primary audience is major donors. Her request reads: "Create a PowerPoint presentation that tells our impact story visually and shows the return on donors' investment." She checks that this emphasis comes through before she treats the deck as final.